A backend developer named Priya keeps running into the abbreviation MCP in team discussions and has been piecing the topic together from scattered blog posts. She wants one ordered path through the subject instead of a pile of browser tabs.

Claude Academy has a course for this, called "Introduction to Model Context Protocol" (MCP is short for Model Context Protocol). It fits her need because the material is arranged in a fixed sequence of four parts:

1. Introduction
2. Hands-on with MCP servers
3. Connecting with MCP clients
4. Assessment and wrap up

To use it, Priya opens the Courses area of Claude Academy, selects "Introduction to Model Context Protocol", and works through the parts from the first to the fourth. The practical server part comes before the part on connecting with clients, and the assessment comes last.